A furniture maker who sells online has reached the point where marketing eats the hours he needs in the workshop. He would like someone to take that work off his hands, and he would prefer to ask for it from the chat he already has open with Claude. The Revnu connector is built for this handoff: it lets Claude pass go-to-market work, meaning marketing and sales tasks, to Revnu. Revnu is a separate AI growth agent, and its marketplace listing says it works like a growth hire or a marketing team for a business. Claude's part is to delegate, and Revnu's part is to carry out the job. The comparison to a hired team is the listing's own claim about the product.